**SKILL.md loads on demand, so why bother keeping it short?**

*I learned that Claude only reads an Agent Skill's `SKILL.md` when the Skill becomes relevant. Great, so I can dump my whole knowledge base in there for free, right?*

On-demand loading delays the cost, but it doesn't remove it. You're correct that only the Skill's name and description are pre-loaded at startup, and that `SKILL.md`, the main instruction file, stays out of the context window until the Skill is relevant. From the moment Claude loads that file, however, each of its tokens competes with the conversation history and other context.

That means a bloated `SKILL.md` takes up shared space exactly when the Skill is in use. Edit it for conciseness on the assumption that it will be loaded.